Churn signals, upsell triggers and competitive displacement are the topics of a mock sales playbook knowledge base. Alongside it sit mock account details and a recent interaction history made up of quarterly business review (QBR) notes and support touchpoints. Together these form the dataset for the Account Intelligence Agent, the pre-renewal briefing breakout of Anthropic's `anthropics/agent-sdk-workshop` repository.